**My Claude Managed Agents session shows `idle`, yet archiving it returned a 400. I thought idle meant it was safe to archive?**

An `idle` status isn't sufficient when a workflow run is still open. In Claude Managed Agents (beta), `idle` means that the agent is waiting for input, and a session can be in that state with a run unfinished. Archiving such a session has two possible outcomes: it might return a 400 error, or it might succeed and end the run. Deal with the runs before you archive. Either send a `user.message` event that asks the agent to stop its runs, or wait until each run has ended. After that, archive the session once it is `idle`.